**What is IDC Quanta, and can anyone use it with Claude?**

IDC Quanta is a plugin listed in the Claude marketplace at claude.com/marketplace/plugins/idc-quanta. According to its listing, it brings IDC market intelligence and technology sourcing into Claude, grounded in live IDC data with cited sources. In practice that covers two kinds of work: asking questions about technology markets, such as their size or which vendors lead them, and getting help choosing a technology to buy. It is not open to everyone, because the listing says the plugin requires an IDC subscription.